At a food delivery startup on Claude Enterprise, an organization owner creates a credential for the team's log forwarder, closes the dialog, and goes to lunch. That afternoon the backend developer asks for the value, and nobody has it.

A Compliance Access Key, the credential for the Compliance API, shows its full secret only once, at creation in claude.ai. The value begins with `sk-ant-api01-`. With no copy saved, the owner has to create another key.

On the second try, the owner opens the secrets manager beforehand, clicks **Create**, and copies the displayed secret straight into it. It should not go into source control or SIEM forwarder configuration.

The prefix helps when checking what was stored. `sk-ant-api01-` marks a Compliance Access Key, whereas `sk-ant-admin01-` is a Console Admin API key and `sk-ant-api03-` a Claude API key.